**Unpushed file changes after a subagent is resumed**

File changes that a subagent made but never pushed may no longer exist once a new Claude Code process picks that subagent up again. For self-hosted runners, Claude Code tells the subagent so with a one-time notice at resumption, whichever runner the new process is on. That notice first shipped in version 2.1.333, released November 30, 2026.